**Claude Code Base Action: prerequisites for contributors**

Claude Code Base Action is a GitHub Action that runs Claude Code inside GitHub Actions workflows. Its contributing guide, `base-action/CONTRIBUTING.md` in the anthropics/claude-code-action repository, lists four prerequisites. The first is the Bun runtime. The second is Docker, which is used for running GitHub Actions locally. The third is act, from nektos/act, which the project's test script installs automatically. The fourth is an Anthropic API key, needed for testing.